**`plugin_ids_added` and `plugin_ids_removed`**

`plugin_ids_added` and `plugin_ids_removed` are fields of `ccr_agent_proxy_profile_updated`, the Activity Feed event recorded when a Claude Tag Bundle's instructions, repositories, or plugins change. Each lists up to 100 plugins. A companion field, `plugin_ids_incomplete`, flags lists that might leave plugins out. If an event has no `plugin_ids_incomplete` value at all, it doesn't name the plugins that changed. The Claude Tag API is in beta for Claude Enterprise organizations only.